`maxTokens` is spelled in camelCase in the Anthropic PHP SDK and is passed as a named argument, alongside `model` and `messages`, in a basic message request to the Claude API. Each entry in `messages` is an associative array with `role` and `content` keys. This request targets Claude Opus 5.6, with `$client` an `Anthropic\Client`:

```php
$message = $client->messages->create(
    model: 'claude-opus-5-6',
    maxTokens: 16000,
    messages: [
        ['role' => 'user', 'content' => 'What is the capital of France?'],
    ],
);
```